After a print shop's owner approves a layout-assistant product, the browser lands back on the product carrying a short code. The developer's first draft saves that code in the customer record as though it were the lasting link to the shop.

In Linked billing, a feature of Claude Platform OAuth (in beta), that value is a one-time code, and one more step remains. The product's back end sends the code to `auth.claude.com` in the code exchange. The response carries the connection ID and OAuth tokens, where the connection is the tie between the shop's Claude organization and the developer's OAuth app.

The browser's part ends with delivering the code to the back end. The fix is to have the back end run the exchange and work from the connection ID and tokens that come back.